# Design note: preview state in a Claude Managed Agents chat client

**Context.** The client shows replies from a Claude Managed Agents session (beta, header `managed-agents-2026-04-01`) and uses event deltas to display text during generation. An `event_start` announces an upcoming message, `event_delta` events add text to it, and a buffered `agent.message` delivers the finished content.

**Decision 1: previews stay in temporary state.** They are a best-effort display aid, whereas the buffered `agent.message` is authoritative. Conversation history is built only from buffered events, which form a complete and correct stream even for a client that ignores previews.

**Decision 2: previews are keyed by the event they describe.** Persisted events have their own `id` and `processed_at`, but `event_start` and `event_delta` have neither. Their only identifier is the `id` of the previewed event. The dispatcher matches their type strings explicitly, since they do not follow the `{domain}.{action}` convention of persisted events.

**Decision 3: manual accumulation.** SDKs that support event deltas all provide a helper for the content block `index` (spelled `Index` in Go and C#). This client needs its own bookkeeping, so it uses the language-independent pattern: a temporary map from `(event_id, index)` to text, reconciled against the buffered event once per model request.

**Decision 4: free state on the buffered event.** A connection sends no more than one `event_start` per `event_id`, and the buffered event is the final thing it delivers for that `id`. Entries can be deleted at that moment. The guarantee is per connection.

**Retention.** Clearing the map does not remove the transcript. Sessions are stateful, and transcripts persist until deleted. Managed Agents is not eligible for zero data retention (ZDR), except self-hosted Managed Agents under Legacy ZDR.